Site Ranking, one of the two key services of the Medidata connector in Claude, gives Claude access to three kinds of data: aggregated historical operational enrollment data, population/country data, and standardized site data. The service helps predict which clinical trial sites align with enrollment goals. It is available only to subscribed customers of Medidata's Intelligent Trials/Study Feasibility application, whose subscription access must match any queries.